**If my skill URL names a branch, can someone's push change my agent overnight?**

*I want a directory from Anthropic's open-source `anthropics/skills` repository, but tracking a moving branch makes me nervous.*

A push upstream won't reach your agent by itself. For a skill reference shaped like `https://github.com/<owner>/<repo>/tree/<branch>/<dir>`, the `ant` CLI's `ant apply` downloads the directory, uploads it as a skill, and pins it to the commit that the URL resolved to. Later applies stay on that commit until you ask to move:

```bash
ant apply --upgrade
```

The same URL form works for other GitHub repositories, including your own. When the repository is private, set `GITHUB_TOKEN` before you run the command.